A marketing analyst notices something odd in Slack. In a private chat, Claude uses a tool she connected to her own Claude account, yet in the team channel it seems to work with a different set of tools. She wonders whether something is broken.

This is how Claude Tag, in beta on the Team and Enterprise plans, is designed. In a direct message with @Claude or in the AI assistant panel, Claude has the capabilities she enabled in her personal Claude account, such as web search and her connected tools. Tagging @Claude in a channel follows different rules. There Claude acts under the organization's identity and uses the tools and access that an admin set up for that channel. For her own connections she should use a direct message or the panel, and for the team's tools, the channel.